Aisha's sales team takes calls hosted by clients, outside her own company, and she wants a bot to attend and transcribe them. The Zoom plugin's Linux transcription bot guide says to use OBF tokens when a bot joins external Zoom meetings. The token comes from the Zoom REST API:

```bash
curl -X POST "https://api.zoom.us/v2/users/{userId}/token?type=obf&ttl=7200" \
  -H "Authorization: Bearer YOUR_ACCESS_TOKEN"
```

OBF tokens carry a condition: the owner must be present. For that reason the guide tells developers to implement retry logic for the meeting join. Its example, `joinMeetingWithRetry(int max_attempts = 5, int retry_interval_ms = 60000)`, calls `Join()`, waits for the join callback, sleeps between attempts and returns false once every attempt has failed. If Aisha's bot shows up before the owner does, it tries again instead of giving up at once.